An investor is studying companies that turn a typed description into a working, deployed application. He is curious what such a company runs underneath when its customers' apps need agent infrastructure, and how much time a hosted option saves.

Anthropic offers Vibecode as a case. According to Anthropic, Vibecode helps its customers go from prompt to deployed app using Claude Managed Agents as the default integration. Managed Agents is Anthropic's suite of composable APIs for building and deploying cloud-hosted agents. On speed, Anthropic says that Vibecode's users can now spin up that same infrastructure at least 10x quicker than before. The figure is Anthropic's claim, made in its April 8, 2026 announcement of Managed Agents.